Claude Opus 5.6, Opus 5.5 and Opus 5 outperform Claude Opus 4.8 in many areas, and Anthropic set their safeguards to match those capability gains. The safeguards are still being refined so that fewer legitimate requests get blocked. That work includes fine-tuning the classifiers, which are the automated safety checks, to reduce false positives, and factoring in a range of account trust signals. Feedback from users helps guide it.